**Q: I administer Claude Code for our engineering team. People have started installing mods, and I'd like a say in which ones run. Is that purely up to each developer?**

It's in your hands. Administrators use managed settings to decide whether mods run and which ones do. Mods are plugins whose code runs inside Claude Code with the user's permissions, and they're on by default. You can also enforce a policy by writing a mod of your own. The built-in `sec-default` mod, whose source is public in the `mods` directory of the Claude Code repository, is a model for that kind of policy mod.

When the organization's `allowManagedModsOnly` option stops a mod, its plugin stays installed, and that plugin's skills, commands, agents, and MCP servers still load.